**JAKALA's path to production agents: a sequence**

Anthropic's case study of the data and AI company JAKALA tells the story in the following order.

**More than a decade of in-house modeling.** JAKALA built hundreds of AI/ML models, covering propensity, segmentation, marketing mix modeling, geospatial analytics, and recommendations. What held back scaling across regulated industries, said Marco Di Dio Roccazzella of the Data and AI Business Line, was "model trustworthiness inside multi-step agentic workflows at enterprise scale."

**Outside pressure.** Generative AI engines were displacing traditional search as the way customers find brands, and JAKALA's clients had no established way to measure their visibility inside those engines. Meanwhile the economics of labor-intensive delivery were tightening.

**Model evaluation.** JAKALA tested leading frontier models on inputs of up to 200,000 tokens, on multi-step agents calling its internal APIs, and on synthesis tasks. Grades covered factual reliability, instruction-following over long agentic chains, latency and cost per task, and "safe failure," meaning admitting uncertainty instead of fabricating.

**The cruise assignment.** Several models received an identical job, a week's end-to-end media-performance analysis for a luxury cruise client that included tool calls into JAKALA's geo-intelligence engine. Only Claude's output cleared the senior strategy directors without revisions (the case study does not name the version tested). Amedeo Guffanti of the Activation Business Line said, "That was the signal."

**Deployment.** The first production agent took about a quarter to go from design to live client use, and the second took half that. By the fifth iteration JAKALA had a repeatable pattern that ships agents in weeks.

**Reported results.** About 70% of senior team time was redirected from systematic work such as data assembly and reporting to higher-judgment client work, and overall team productivity rose about 30%.